**Q: I don't have a fixed SSH hostname, because a script of mine hands me one. Can a Code session in Claude Desktop use that script?**

Yes, in the macOS and Linux apps. Claude Desktop v3.6556.1 (2026-10-22) added SSH connections for Code that get their host from your own command. Setup takes two steps:

1. In your Claude Code settings, add an entry under `sshHostCommands` with an `id`, a `name` and a `command`.
2. In the environment menu, choose "Create" with the name you gave the entry.

The release added this for the macOS and Linux apps only, and it is not available in third-party deployments.